# Retired models whose recommended replacement is Claude Opus 4.8

When Anthropic deprecates a Claude model, it names a recommended replacement and sets a retirement date. The model works until retirement, and requests to it fail afterward. Five retired models, covered by four separate announcements, share one recommended replacement on the Claude API: `claude-opus-4-8`.

The oldest two are Claude 2 (`claude-2.0`) and Claude 2.1 (`claude-2.1`). Developers were notified on January 21, 2025, and both models were retired on July 21, 2025. Claude Sonnet 3 (`claude-3-sonnet-20240229`) was part of that announcement and has the same two dates, but its recommended replacement is `claude-sonnet-5-5`.

Claude Opus 3 (`claude-3-opus-20240229`) came next. Its deprecation was announced on June 30, 2025, and it remained available until its retirement on January 5, 2026. Applications that still name it are directed to `claude-opus-4-8`.

On April 14, 2026, Anthropic deprecated Claude Opus 4 (`claude-opus-4-20250514`) together with Claude Sonnet 4 (`claude-sonnet-4-20250514`). Both were retired on June 15, 2026. This announcement also splits by model: Claude Opus 4 maps to `claude-opus-4-8`, while Claude Sonnet 4 maps to `claude-sonnet-5-5`.

The most recent of the five is Claude Opus 4.1 (`claude-opus-4-1-20250805`), deprecated on June 5, 2026 and retired on August 5, 2026, again with `claude-opus-4-8` as the recommendation.

Models announced together can therefore have different replacements, as the January 2025 and April 2026 announcements show. All of these dates apply to Anthropic-operated platforms such as the Claude API. Amazon Bedrock and Claude Models on Google Cloud (Google managed) are partner-operated and set their own retirement schedules.